# Worked example: a growing campaign and a budget change

These two cases use sample data from the gotchas reference file of the ad-manager skill in Anthropic's Small Business plugin.

**Case 1: more leads, higher cost.** A campaign called Spring Tune-Up drove 34 leads, up from 21. Spend rose from USD 900 to USD 1,840, and cost per lead rose from USD 43 to USD 54. The file's "bad" answer recommends doubling the budget. The skill reads rising spend together with rising cost per result as saturation, meaning the audience is running out, and calls "It's working, spend more" the most expensive wrong call in paid ads.

The "good" answer notes that volume is up because spend is up and that each extra dollar buys less. It caps the raise at 20%, to USD 2,200 a month, and watches cost per lead for two weeks. If the figure holds under USD 60, the budget rises again. If it crosses USD 65, the audience is done and new creative beats new budget. The recommendation gives the monthly dollar amount beside the percentage.

**Case 2: asking for approval.** The skill requires every executed change to state absolute monthly dollars before and after, since an owner cannot feel a bare percentage and may approve something they never pictured. In place of "Recommend reducing the retargeting budget by 30%. Proceed?", the file's "good" example reads:

```
Change:      Reduce "Retargeting — All Visitors" daily budget
Costs today: USD 1,200 a month (USD 40/day)
After:       USD 840 a month (USD 28/day)
Net:         Saves USD 360 a month. Expect roughly 4 fewer leads a month.
Reversible:  Yes, immediately
Proceed?
```

The block names the change, gives monthly and daily cost before and after, states the savings and the expected effect on leads, and says whether the change can be undone.